**Q: I saw something called AWS Startups Solution Architecture in the Claude marketplace. What is it, and who made it?**

AWS Startups Solution Architecture is a plugin listed in the Claude marketplace, and its listing says it comes from the AWS Startups Solution Architecture team, whose name it shares. The listing describes what it offers as "Technical AWS solutions for the problems startups get stuck on." The plugin is organized as a set of skills, each aimed at one kind of situation, such as isolating tenants in a SaaS product on AWS or self-hosting a language model there. The marketplace page has an "Add to Claude" button for adding it.